A freelance web developer named Tomasz has a free hour between two client calls on Friday afternoon. He has heard that Claude Code can pick up written instructions on its own, and he wants to know whether he can learn the technique in that gap. He would also like something to show on his portfolio afterward.

The Claude Academy course "Introduction to agent skills" suits the time slot: it has 6 lessons and takes about 1 hour. It covers skills, which are guidance written once that Claude Code reads automatically when a request matches. On the portfolio question, the answer is no, because this course does not award a completion badge. Tomasz can finish all 6 lessons in roughly his free hour and come away able to create a skill, but he should not expect a badge at the end.